# How to register hooks in the Python Claude Agent SDK

A hook is a callback that the Claude Agent SDK runs when an agent event occurs. In Python, hooks go in the `hooks` field of `ClaudeAgentOptions`.

**1. Write the callback.** It takes three arguments. An empty dictionary as the return value makes no decision, so normal permissions apply.

```python
async def my_callback(input_data, tool_use_id, context):
    print(input_data["hook_event_name"])
    return {}
```

**2. Build the `hooks` dictionary.** Each key is an event name such as `'PreToolUse'`, `'PostToolUse'` or `'Stop'`. Each value is a list of matchers, and a matcher holds an optional filter pattern plus the callbacks.

**3. Pass the options to the client.** Inside an async function, open the client, send a prompt and read the response:

```python
from claude_agent_sdk import ClaudeAgentOptions, ClaudeSDKClient, HookMatcher

options = ClaudeAgentOptions(
    hooks={"PreToolUse": [HookMatcher(matcher="Bash", hooks=[my_callback])]}
)

async with ClaudeSDKClient(options=options) as client:
    await client.query("Your prompt")
    async for message in client.receive_response():
        print(message)
```

The `"Bash"` matcher runs the callback for Bash commands. On Claude Code v2.1.314 or later, it also runs on `PreToolUse` and `PermissionRequest` for Monitor commands, which the callback can deny but not approve.

**4. Pick further events by adding keys.** These four work in Python as well as TypeScript:

- `PreToolUse` runs on a tool call request and may block or modify it, for instance to refuse a dangerous shell command.
- `PostToolUse` runs after a successful tool call, for instance to record file changes in an audit trail.
- `PostToolUseFailure` runs when a tool's execution fails, for instance to log or handle the error.
- `Notification` runs on agent status messages, for instance to forward updates to Slack or PagerDuty.